Chat bubbles reading "checking the next folder" have flooded a photo studio's archiving app, and the few useful messages are buried among them. The developer had routed everything the Claude Fable 5 agent said through `send_to_user`, a developer-defined tool that shows its input to the user word for word while the turn continues.

That tool earns its place when the interface depends on verbatim content mid-task. Examples are a generated code snippet, a drafted message, a progress update with specific numbers (such as how many photos were tagged), or a direct answer to a question asked mid-loop. Narration and internal reasoning do not belong there, and sending them defeats the purpose.

The developer limits the tool to user-facing content in the system prompt. If the agent only ever narrated routine progress, the model's own summaries would typically be adequate, and the tool could be dropped.